**I'm worried about a bug in my hook's JSON. If the output has the wrong shape, does my exit 2 get thrown out too in Claude Code?**

No, the block holds. When a Claude Code hook exits with code 2 and prints JSON that fails schema validation, the action is still stopped. Claude Code takes the text your hook wrote to stderr as the blocking reason, so write a useful message there even when you also print JSON.

The validation failure itself gets recorded in the debug log. If your JSON fields seem to have no effect while the block works, that log is where to find out that the output was rejected.